The Code Modernization Playbook by Anthropic sets weeks 5-8 of its example timeline as the period for completing the first full system migration from on-premise servers to cloud. AI agents handle code translation while preserving exact business logic. They also generate comprehensive test suites covering edge cases found in production data, create API wrappers for a gradual transition, and produce documentation that explains every transformation decision. The phase's goal is to achieve production cutover by week 8, with the legacy system decommissioned.